Priya maintains internal tools at an insurance brokerage. A colleague handed her a Zoom key and a Zoom secret and asked her to get call recordings transcribed. She is unsure which value goes where when proving her server's identity.

In the Zoom plugin's Fast Mode Node Example, a backend proxy for Zoom Scribe transcription, the two values have different jobs. The server builds a JSON Web Token (JWT) signed with HS256, using `KJUR.jws.JWS.sign` from the `jsrsasign` package. The key, read from the `ZOOM_API_KEY` environment variable, goes into the payload as `iss`. The secret, read from `ZOOM_API_SECRET`, is the final argument and signs the token. The payload also carries the timestamps `iat` and `exp`.

```js
function generateJWT() {
  const iat = Math.round(Date.now() / 1000) - 30;
  const exp = iat + 60 * 60;
  return KJUR.jws.JWS.sign(
    'HS256',
    JSON.stringify({ alg: 'HS256', typ: 'JWT' }),
    JSON.stringify({ iss: process.env.ZOOM_API_KEY, iat, exp }),
    process.env.ZOOM_API_SECRET,
  );
}
```